# Design note: dispatching on block type in a Claude tool client

**Context.** A Python client calls Claude Sonnet 5.5 (`claude-sonnet-5-5`) through the Anthropic SDK with thinking and tools both enabled. A reply's `response.content` is a list that can mix several kinds of block, so position is not a dependable way to find a tool request.

**Decision 1: branch on `block.type`.** Each kind has its own attributes.

| `block.type` | Attributes to read |
|---|---|
| `thinking` | `block.thinking`, `block.signature` |
| `text` | `block.text` |
| `tool_use` | `block.name`, `block.input`, `block.id` |

**Decision 2: filter for all tool requests.** The executor walks a generator of tool_use blocks, as the Claude Cookbook notebook "Extended thinking with tool use" does. Taking only the first match would leave any further requests in the same assistant turn without an answer.

**Decision 3: pair results by ID.** The three tool_use attributes divide the work: `name` says which tool Claude wants, `input` holds the arguments, and `id` is copied into the result's `tool_use_id` so that Claude can tell which request a result belongs to. The tool's return value is turned into a JSON string for `content`.

```python
import json

tool_results = []
for tool_use_block in (b for b in response.content if b.type == "tool_use"):
    tool_result = weather(tool_use_block.input["location"])
    tool_results.append(
        {
            "type": "tool_result",
            "tool_use_id": tool_use_block.id,
            "content": json.dumps(tool_result),
        }
    )
```

Here `weather` is the client's own function, and `location` is the field defined in that tool's input schema.

**Constraint.** Filtering is for execution and display only. The assistant content stored in the history stays complete, including thinking and redacted_thinking blocks, because it must be passed back unchanged.